**The list endpoint for External Storage**

`GET /v1/organizations/external_storage` returns your External Storage records, meaning Anthropic's records of the buckets registered for customer-owned storage in Enterprise Frontier Safeguards (EFS, in beta). It is the request to use after Anthropic refuses to register a bucket a second time, since the list shows the registration that already exists. With cURL, send `anthropic-version: 2026-10-21`, `anthropic-beta: efs-2026-10-01`, and an `org:admin` access token in the `authorization: Bearer` header.